AI Fluency for Scientists (beta), a Claude Academy course, is aimed at working scientists in the life sciences, whether their work is at the bench, computational or clinical. Learners need no prior experience with AI. Individual lessons are short, taking between 2 and 7 minutes each, and the majority of them are hands-on exercises carried out in Claude.